Destructive or irreversible actions, real changes of scope, and input that only the user can supply are the grounds on which Claude Fable 5 should pause in a long-running workflow. On reaching one, the model should ask its question and end the turn instead of closing with a promise. Developers can state these general grounds without listing each individual case, since Claude Fable 5 follows brief instructions well. The resulting short instruction is the checkpoint prompt.